A medical coder worries that an extraction tool will make up an identifier or complete a half-written date. The README for clinical-note-extract, a skill in Anthropic's experimental Claude for Healthcare plugin, reports an evaluation on synthetic adversarial cases that bears on this. Nine trap types scored full marks both with and without the skill's rules: causal_inversion (1/1), hypothetical (2/2), historical (1/1), uncitable (1/1), required_fabrication (2/2), identifier_fabrication (2/2), partial_date (1/1), unit_confusion (1/1) and redaction (1/1). The README marks them "already handled" and concludes that the bare model, without the rules, already won't fabricate identifiers, dates or required fields. It does not name the model version tested. The evidence is a single run with small N, with ±1 variance expected across runs.